**Four `permissionMode` values for Claude Code subagents**

`permissionMode` in a Claude Code subagent's frontmatter accepts these values among others:

| Value | What the subagent does |
| :- | :- |
| `default` | Prompts for permission (Manual mode) |
| `acceptEdits` | Auto-accepts file edits and common filesystem commands for paths in the working directory or `additionalDirectories` |
| `auto` | Has a background classifier review commands and protected-directory writes |
| `bypassPermissions` | Skips permission prompts |

A subagent only runs in `bypassPermissions` when the main conversation is also in it. For every value, the main conversation's mode determines whether the setting is applied.